`created_by_actor_id` is a field of the `ServiceAccountWorkspaceMember` object in the Claude API, the object that represents a service account's membership in a workspace and that the Add Workspace To Service Account endpoint returns. It holds the tagged ID of the actor who created the membership, in the form `user_...` or `svac_...`. The field's type is string or null.